NDA reviews at Priya's company now run smoothly through a Claude Project, but about 15 MSAs a month still get handled the old way, with standards explained from scratch each time.

The same approach can be replicated for other high-volume agreements. For MSAs, she uploads the MSA playbook and template and asks Claude for a separate standards guide that follows the same structure as the NDA guide. She also asks for project instructions to use in a new MSA Review Project. The MSA work thus gets its own guide, its own instructions and its own Project.

The order matters: expansion comes once the NDA workflow is running and calibrated. From there, she can repeat the pattern for vendor agreements, employee contracts and other high-volume legal processes.